**Dual-era MCP client meeting a modern server**

A dual-era client in the Model Context Protocol (MCP) supports both modern versions (`2026-07-28` and later, per-request `_meta`) and legacy versions (`2025-11-25` and earlier, `initialize` handshake). Against a modern server it works and stays modern. On stdio, its `server/discover` probe returns a `DiscoverResult` or an `UnsupportedProtocolVersionError`. On HTTP, its first modern request either succeeds or returns a modern error. Neither outcome causes a fallback to `initialize`.